**Helping a flagged user rewrite their message**

Two things should reach a user after content moderation blocks their input or flags a response: the reason for the decision and how to rephrase appropriately. Anthropic recommends this for production moderation with the Claude API and describes the goal as informative, constructive feedback. Its Python examples request the text in the same JSON object as the verdict, using this line of the prompt's format:

```
"explanation": [Optional. Only include if there is a violation.]
```

The feedback in those examples therefore comes from the `explanation` field.